**One code path for good news and bad news about a bucket**

A handler for customer-owned storage events in Claude API organization webhooks (beta) doesn't need to branch on the event type at the start. Whether a failure or a recovery arrives, it answers with `2xx` and then asks the Admin API for the bucket whose ID sits in `data.id`. What comes back is a stored verdict from the most recent daily check that produced a result, not a fresh probe of the bucket, and `status.last_checked_at` dates it. The branching happens on that verdict, which is the `status.healthy` field.